Lena automates inventory analysis for a furniture wholesaler. Her assistant should run scripts and edit files freely, but everything it needs is in the stock file, so searching or fetching web pages has no place in the job.

Claude Managed Agents handles this inside one tool entry. The `agent_toolset_20260401` toolset provides eight tools, including `web_search` and `web_fetch`. Its `default_config` applies to every tool in the set, and entries in `configs` override specific tools. In the Python call `client.beta.agents.create` she passes:

```python
tools=[{
    "type": "agent_toolset_20260401",
    "default_config": {
        "enabled": True,
        "permission_policy": {"type": "always_allow"},
    },
    "configs": [
        {"name": "web_search", "enabled": False},
        {"name": "web_fetch", "enabled": False},
    ],
}]
```

The default turns the tools on under the `always_allow` permission policy. The two overrides disable the web tools for offline analysis, which leaves `bash`, `read`, `write`, `edit`, `glob` and `grep` enabled.